**The error lists two scopes. Must my new key have both?**

*The Claude Compliance API sent me this:*

```json
{
  "error": {
    "type": "permission_error",
    "message": "Missing required scopes. Got: ['read:compliance_activities'] Needed one of: ['read:compliance_user_data', 'read:org_audit']"
  }
}
```

One is enough. Scopes are the permissions a key carries, and the list after `Needed one of:` holds alternatives that the request would accept: here `read:compliance_user_data` or `read:org_audit`. The list after `Got:` reports what your key holds now, which is only `read:compliance_activities`. Create a key carrying one of the accepted scopes and resend. Read the lists yourself when debugging, but have code match on the status and `error.type`, because the message wording might change.